Phase 1 of the earnings-analysis skill's workflow in anthropics/financial-services is called Earnings Data Collection, and the workflow estimates it at 30-60 minutes. Step 1 of the phase is "Identify the Latest Earnings Period." It has four parts: searching for the latest earnings release, understanding the company's fiscal calendar, passing a mandatory verification that the latest data was obtained, and handling variations in how companies name their quarters.